**The refactor of our prompt builder passed code review and the `cache_control` markers are untouched. Safe to assume Claude is still caching?**

No. Having markers in place does not prove that requests hit the cache. The `usage` object in the Claude API response is the only ground truth for whether prompt caching works. A refactor can change the rendered bytes before a breakpoint while leaving every marker where it was, and the requests will keep succeeding at a higher cost.

Send real requests through the new code and read three fields: `cache_read_input_tokens` (served from cache), `cache_creation_input_tokens` (written to cache), and `input_tokens` (uncached, full price). Repeat this whenever the code that assembles `tools`, `system` or `messages` changes. A check done at initial setup says nothing about later versions of that code.